**Storage requirements: saving Claude conversations that pause for a slow tool**

Our report generator calls the Claude API with thinking enabled on Claude Haiku 4.5. Some tools run for minutes, so the conversation is written to a database between the tool request and the `tool_result`.

**R1. Store thinking blocks verbatim.** A thinking block is Claude's reasoning output. The one that accompanied a tool request has to go back with the tool results in full, unedited and still carrying its signature, because the API authenticates thinking blocks through cryptographic signatures. The store may not trim, summarize or rewrite it.

**R2. Rebuild the tool result request from six parts, in order:** tools, user message, thinking, text response, tool use, tool result.

**R3. Write no cleanup job for old thinking.** Claude Haiku 4.5 strips previous thinking blocks. Once the next `user` message arrives, the API removes the finished cycle's block by itself if we send it. The input Claude then works from is the tools, the first user message, the first text response, the tool use, the tool result, the second text response and the new user message.

**R4. Record the model per conversation.** Should we move to a model that keeps previous thinking blocks, such as Claude Opus 4.5 or Claude Haiku 5.5, that old block stays in context unless we apply thinking block clearing.

**R5. Accept both reply shapes after a tool result.** When interleaved thinking is off, Claude's answer to a `tool_result` is plain text, and further reasoning waits for the next `user` message. Interleaved thinking lets Claude reason between tool calls, including after results arrive, so the schema allows a thinking block in that position too.